When an app needs the color definitions that Zoom provides for calendars and events, it sends GET to `/calendars/colors`, the operation `Getcolor`. When it needs free/busy information covering a set of calendars, the request is a POST to `/calendars/freeBusy`, with a capital B in the path, and the operation ID is `Queryfreebusy`. Both Zoom Calendar API endpoints are listed in `references/calendar.md` of the Zoom plugin in anthropics/knowledge-work-plugins.